**Q: I'm new to the Claude API. Is there a way to find out how big my request is in tokens before I actually ask Claude to answer it?**

Yes. The Token Count API does exactly that. Send your request to `POST /v1/messages/count_tokens` instead of `POST /v1/messages`, and the API counts the tokens in the Message without creating it, so Claude generates no reply.

The count is not limited to plain conversation text. It also includes tools, images and documents that are part of the Message. If your request attaches a document and defines a couple of tools, put those same elements in the body that you send for counting, and they are included in the number.